# Small tasks in a large frontline workforce: the case of Advantage Solutions

Advantage Solutions sits between 4,000 manufacturers of consumer packaged goods (CPG) and the retailers that sell their products. It is a large North American provider of retail solutions, and its 60,000 frontline employees, whom it calls teammates, demo products and restock shelves overnight in more than 90% of US zip codes. In-store demonstrations, retail merchandising routes, overnight restocking and similar frontline operations come to roughly 70 million labor hours a year.

At that size the cost of manual work is diffuse. Going into 2026 the company had AI experiments in pockets but no central owner for them. One demo business unit had automated 90% of its scheduling for thousands of daily shifts, yet most teams were experimenting on their own.

Event management shows how short tasks accumulate. An event manager oversees in-store product demos, and on each shift checks off supply availability and compliance items with paper and highlighters, which takes 20 to 30 minutes. According to Anthropic's case study, Advantage was building a tool, in part with Claude Code, that lets the manager photograph the cart setup and receive a verified compliance check in minutes. The company projected that the tool would redirect over 70,000 labor hours a year to teammate training and presence on the store floor. That figure was the company's estimate for a tool still under construction.

CEO Dave Peacock has described AI as "an enabler." In his account it lets teammates do more meaningful work, lets leaders make faster and better decisions, and will increasingly help Advantage show up for customers in ways that set it apart.